**Q: A friend on Max has Claude clicking around inside the apps on her computer. I'm on a Team plan and don't see it. What is that feature, and why don't I have it?**

She's using computer use, which lets Claude operate apps on your computer directly by clicking, typing, and navigating your screen. It's available on Pro, Max, and Ultra plans. On Team and Enterprise plans, it is in beta for some organizations and works once an Owner turns it on, so check with your Owner.

Two limits apply. Computer use works only while Claude Desktop is open. Also, the default confirmation that Claude asks for before permanently deleting files in connected folders doesn't cover computer use.